The `config` argument of `$client->beta->environments->create` describes a Claude Managed Agents environment as a nested PHP array. For a cloud environment with limited networking, the outer array sets `type` to `cloud`, and the inner `networking` array sets `type` to `limited` with `allow_package_managers` and `allow_mcp_servers` both `true`. These keys are written in snake_case in the Anthropic PHP SDK call.

```php
$environment = $client->beta->environments->create(
    name: 'my-dev-env',
    config: [
        'type' => 'cloud',
        'networking' => [
            'type' => 'limited',
            'allow_package_managers' => true,
            'allow_mcp_servers' => true,
        ],
    ],
);
```